**`SkillRegistry.index_block` and `load_skill`**

`SkillRegistry.index_block` produces the skill index, sorted by name, and that index is the only skill content in the static prompt of the anthropics/commerce-agents reference agents. The `load_skill` tool returns the body of one skill. On the Agent SDK, `ensure_project_skills` links the same skill directories into `.claude/skills/`, and `SKILL_TOOL_ADAPTER` points the model at the SDK's `Skill` tool; both are in `commerce_common/agent_sdk.py`. The hosted manifests list the directories under `skills[]` in `agent.yaml`.